Someone who edits only the comment on a Security posture attestation has to save the attestation again. In Anthropic's Compliance API, that save looks the same as any other save that keeps the value. Neither the comment's text nor any indication that a comment exists reaches the Activity Feed, so an `org_security_control_attestation_updated` activity cannot show whether a comment was added or edited.